An operations lead at a logistics company already pays for a chaos engineering platform and asks a colleague whether Claude could work against the company's real setup instead of giving generic advice. The company's platform is Steadybit, and the Steadybit connector for Claude answers the question directly: it lets Claude work with the user's own Steadybit tenant. Through that connection Claude can do three things. It can explore what the company runs, it can design and execute chaos experiments against those systems, and it can interpret the results afterward. So the lead can ask Claude to look over the services in the tenant, propose a fault-injection test for one of them, and then explain what the run showed.